A community radio station generates show notes inside a container image that nobody has rebuilt in months. After the station moved its Claude usage to a Google Cloud project, the engineer added the new environment variables to the container, yet the command-line tool behaves as if they were absent.

The installed version is the first thing to check. Releases of the `ant` CLI before 1.39.0 ignore the settings for Claude Models on Google Cloud (Anthropic managed), such as `ANTHROPIC_GOOGLE_CLOUD_PROJECT` and `ANTHROPIC_GOOGLE_CLOUD_WORKSPACE_ID`. Such a release may send its requests to the Claude API instead.

The engineer should rebuild the image with the latest `ant`, meaning 1.43.0 or later. If the container also runs `ant apply`, that command has a version requirement of its own to look up. Afterwards, `ant auth status` should show `Google Cloud` as the active credential.